**Q: I read that Anthropic's SDLC playbook uses hooks as approval gates. That's a deployment-only thing, right?**

No, although the play "Hooks as approval gates" sits in the Deploy stage of Anthropic's AI-native SDLC playbook because the release gate is the clearest case. A hook is a script that runs before Claude acts, and it can allow, ask or block. The "ask" outcome pauses the action until a specific person approves, which is what release gating needs. Hooks run wherever Claude acts, and the playbook gives examples from other stages. During Build, they can block edits to migrations and infra that have no change ticket. During Test, they can stop the agent from editing test files while it works on a fix task.